Can a particular user, or a particular group, reach a specific URL under ZIA policies? ZIA is the internet access product of the Zscaler cloud security platform, and the Zscaler plugin in the Claude marketplace includes a slash command for answering that question. The command is named `/check-access`.